An online bookstore runs a review-summarizing job as an ECS task in Python. The developer needs one small function that returns proof of the task's AWS identity, in a form the Claude API accepts.

With Workload Identity Federation, that function is a token provider: it returns an AWS-signed OIDC token that the Anthropic Python SDK exchanges for API access. It uses boto3 to call STS `GetWebIdentityToken`:

```python
import boto3


def get_sts_web_identity_token() -> str:
    sts = boto3.client("sts", region_name="us-east-1")
    resp = sts.get_web_identity_token(
        Audience=["https://api.anthropic.com"],
        SigningAlgorithm="RS256",
        DurationSeconds=300,
    )
    return resp["WebIdentityToken"]
```

The region is set because the operation exists only on regional STS endpoints. `Audience` is a list holding `https://api.anthropic.com`, the algorithm is `RS256`, and the duration is 300 seconds. The token itself sits under the `WebIdentityToken` key. The function is handed to `WorkloadIdentityCredentials` as `identity_token_provider`.